**Signing up for a new Claude Console organization**

Sign-up for a new Claude Console organization should be completed by the intended owner, since whoever signs up becomes the Primary Owner. That person uses a work email not already registered with Anthropic, choosing "Continue with Google" or "Continue with email"; "Continue with SSO" also appears if the domain uses single sign-on. They verify the address through the link sent to that inbox, fill in the organization name, entity type, country, and intended use, and choose "Complete setup". The organization is created automatically with a default Workspace.